**Q: I'm an Owner. Where do I enable fast mode for Claude Tag? I can't find it in the Claude Tag settings.**

The toggle lives on the Claude Code settings page, because Claude Tag (Claude in Slack) and Claude Code share it. As an Owner, make two changes:

1. Open **Organization settings > Claude Code** (claude.ai/admin-settings/claude-code) and turn on the **Fast mode** toggle under **Capabilities**.
2. Open **Organization settings > Usage** and turn on usage credits, since fast mode draws from them.

Fast mode gives a thread faster output at a higher cost per token. If your organization is billed through AWS Marketplace, the **Fast mode** toggle is locked.